**New to Agent Skills here. Where is the content of a good one supposed to come from?**

It comes from real expertise, and your job is to get that domain-specific context into the creation process. There are two routes. The first is extraction: you do an actual task together with an agent, steer it as you go, and afterwards turn the reusable pattern into a skill. The second is synthesis: you gather artifacts your project already has, such as runbooks or API specifications, feed them to an LLM and ask it to build a skill from them. Synthesis suits cases where a body of knowledge already exists. With either route, the skill ends up grounded in how your work is really done.